**Organization settings > Connectors for tunneled servers**

**Organization settings > Connectors** in claude.ai is where an Owner adds an MCP server behind a Claude Enterprise MCP tunnel. In the standard steps, the Owner clicks **Add** or **Add connector**, picks the custom connector option, and selects **Web** if the dialog asks for a type. Next come the URL, the name and the authentication settings. The Owner leaves **Tunnel OAuth configuration** off and clicks **Add**. Beforehand, the engineer provides the connector URL, the authentication settings to choose and any OAuth client ID.